A product manager named Aiko added a third-party integration from the Anthropic Directory on claude.ai. The vendor announced an updated instruction pack, but in Claude Code the new version wouldn't load for her, and she wondered whether to reinstall.

Security scanning for MCP skills may be the cause. MCP skills are skills that a server provides over the Model Context Protocol. For third-party Directory connectors added on claude.ai, Anthropic scans them, and a skill version can load only once its scan has finished. A version that fails the scan is blocked. Aiko's update may be waiting on its scan, or it may have failed.

The scanning comes with exceptions and limitations. In some organizations, including those with zero data retention or customer-managed encryption keys, connector skills load with no scan after an Owner turns on the **Skills over MCP** setting.